**The `third-party` row in Claude API plugin analytics**

`third-party` is a `plugin_name` value returned by the Claude API endpoint `GET /v1/organizations/analytics/plugins`. It is an aggregate bucket and does not identify any single plugin. The row gathers plugin activity from any surface (Claude Code, Cowork, or Chat and Cowork unified) whenever the reporting client supplied no plugin name. As a result, an organization's own plugins can add to this bucket as well as to their own named rows.